Header or path? The workspace ID's position depends on the cloud platform in Anthropic's curl examples for listing Managed Agents sessions with the Claude API's beta List Sessions endpoint (`GET /v1/sessions`). For Claude Platform on AWS, the ID is sent as a request header named `anthropic-workspace-id`. For Google Cloud (Anthropic managed), the example sends no such header. Its URL carries the workspace after `workspaces/` and the project after `projects/`, filled in from `$ANTHROPIC_GOOGLE_CLOUD_WORKSPACE_ID` and `$ANTHROPIC_GOOGLE_CLOUD_PROJECT` respectively.